**Checklist: before stepping away from a Claude Code session**

An open Claude Code session can keep drawing usage while nobody is at the keyboard. Go through these items before a long break.

- [ ] **Scheduled tasks.** A task scheduled within the session (session-scoped) continues firing on its interval during idle time. Claude reads the full context at every firing, so a long conversation makes each run expensive.

- [ ] **Background commands.** If a background command stops producing output while you are away from the terminal, Claude checks on it, and each check-in reads the full context. You would return to `Background command "<description>" is still running`, except for commands started by a subagent, whose check-ins show no such message. Stopping the command from `/tasks` ends the check-ins. If you find the message and still need the command, reply to Claude; that ends the check-ins without stopping it.

- [ ] **Session recap and idle compaction.** Both can spend tokens while you are idle, and both can be switched off.

- [ ] **Prompt suggestions.** This feature adds a short request to the session's model after Claude responds, mostly cache reads plus a few output tokens since it reuses the prompt cache. Claude Code omits it when the account is close to or at its limit. Turn suggestions off if you don't want these requests.

- [ ] **The conversation itself.** If the task is finished, `/clear` gives a fresh start at no cost. `/compact` preserves continuity through a summary, but it reads the conversation first, so on a large context it is a large request.